Showing how much of the total a doughnut segment represents takes a sum and a division. In Anthropic's build-dashboard skill, from the data plugin in anthropics/knowledge-work-plugins, the sum is `context.dataset.data.reduce((a, b) => a + b, 0)` and the share is `((context.parsed / total) * 100).toFixed(1)`, which gives one decimal place. The tooltip then prints the segment's label, its value as `formatValue(context.parsed, 'number')` (the skill's number-formatting helper), and the percentage in parentheses. All of this sits in the Chart.js tooltip `label` callback of `createDoughnutChart`, whose last line is:

```javascript
return `${context.label}: ${formatValue(context.parsed, 'number')} (${pct}%)`;
```